**Workspace notes and private channels**

Workspace notes are what Claude Tag has saved while working in a workspace's public channels. A private channel benefits from these notes, so Claude brings what the workspace has already taught it to members' requests there. The relationship runs one way: the private channel does not add to workspace notes. Claude draws on them in the private channel, while anything it learns in that channel is saved to the channel's own notes.